Sometimes a single Claude API call should get more retries than the rest. The Anthropic Ruby SDK handles that with a per-request setting, which affects no other request:

```ruby
anthropic = Anthropic::Client.new
anthropic.messages.create(
  max_tokens: 1024,
  messages: [{role: :user, content: "Summarize the water cycle."}],
  model: Anthropic::Model::CLAUDE_OPUS_5_6,
  request_options: {max_retries: 5}
)
```

Turning retries off for every request is done on the client, replacing the default of 2 with zero. The option has the same name there, `max_retries`:

```ruby
anthropic = Anthropic::Client.new(max_retries: 0)
```